**Is "canceling" a worker just a politer word for killing it? In Claude Managed Agents (beta) self-hosted sandboxes the process ends either way, so I treat them as the same.**

They lead to different results. A worker is the process on your infrastructure that claims and runs sessions. When you cancel it while a session is running, it first shuts that session down, the same way it would if you had stopped the session, and only then exits. A killed process skips all of that, because no teardown code gets to run. The practical cost shows up with memory stores: whatever memory edits had not yet synced at the moment of the kill are lost. Treat cancellation as the normal path for stopping a worker and keep the hard kill for after the worker has had time to finish.